Two different event IDs show up in the payload that Claude Managed Agents emits at the end of a model request, and a parser should keep them apart. One identifies the event itself, such as `"sevt_456"` in `id`. The other, such as `"sevt_123"`, is the value of `model_request_start_id`. The payload also has a true-or-false error flag, `is_error` (for instance `false`), and a `processed_at` timestamp like `"2026-04-07T04:11:32.189Z"`. The event type is `span.model_request_end`.